After changing her Claude subscription, wedding florist Amara noticed that the daily briefing on her Android home screen had been replaced by a message: "This widget isn't available for this account."

The briefing is a Claude-made widget in Claude for Android. Widgets are in beta on the Pro, Max, and Ultra plans, and this notice means her plan doesn't include them.

One cleanup step matters. Her briefing got its content from a scheduled task, which Claude sets up in the chat for things such as a morning digest. A scheduled task keeps running until it's deleted, and each run counts toward usage limits. When a widget showing this notice has a scheduled task, the user should delete that task under Scheduled, so Amara goes there and removes it.